**Keeping `Edit` working after a `Read` leaves the context**

When the original `Read` of a file has been dropped from context, a host using the Claude Agent SDK for TypeScript can still enable a later `Edit`. It does so by seeding `readFileState` with the file's path and modification time, in this shape:

```ts
{path, mtime}
```

Release 0.2.83 introduced the control subtype that performs the seeding, `seed_read_state`.